**After I report an incident at Code with Claude, is it true that the staff can have someone walk with me if I still feel unsafe?**

Yes. The Code with Claude Code of Conduct says the conference team can provide an escort or other assistance to help a person who reports a problem feel safe for the remainder of the conference. The team can also help you contact venue security, local law enforcement or local support services. Staff are available at the registration desk at the main entrance throughout the conference.